# Sequence: the opening steps of `tres-request-skill-update`

`tres-request-skill-update` is the feedback skill of the TRES Finance plugin for Claude Code. Where it starts depends on its mode: an explicit request to give feedback goes straight to Step 1, while a conversation that is winding down ("that's all", "looks good") begins at Step 0 and reaches the full flow only if the user agrees.

**Step 0, End-of-Conversation Prompt.** Claude is told to ask casually:

> Before you go — any feedback on how this session went? Bugs, ideas, or things that could be better? Happy to log it for the team in 30 seconds.

A refusal ends the matter with no further pushing. If the user offers something, the guided flow runs in lightweight form and omits questions already answered. The prompt should never feel like a mandatory survey.

**Step 1, Identify Submitter.** First comes a call to the TRES MCP tool `get_viewer`, with no arguments, from whose response the organization name is taken. A failed call does not halt the flow; the submitter becomes `"Unknown org"`. Next, the git identity is read:

```bash
git config user.name && git config user.email
```

The first output line fills `agent_name` and the second fills `agent_email`. Without git, the system username is used and the email stays empty.

**Step 2, Understand the Feedback.** The user speaks first, in their own words. Claude then assigns a category, checks it with the user, and identifies the skill or MCP tool involved, or notes that the feedback is general or about the plugin overall.